Claude Opus 5.6 and Claude Fable 5.2 require 30-day data retention. They are the only models with that requirement among Claude Opus 5.6, Fable 5.2, Sonnet 5.6, Haiku 5.5, Opus 5.5, Sonnet 5.5 and Haiku 4.5. Some organizations qualify to use the two models with zero data retention (ZDR) instead. Developers who have a ZDR arrangement or use a cloud platform should check the model-specific data retention requirements first, because the Claude API returns a 400 error when a configuration doesn't meet them.